`memory_20250818` is the type of the memory tool in the Claude API. It gives an agent structured note-taking: the agent writes notes to persistent external storage, a directory named `/memories`, and reads them back later. The notes live outside the context window, so the agent can track its progress across tasks and across sessions without holding everything in active context. The tool has first-party API support, which means a team can adopt it without building orchestration infrastructure.